**Q: I'm a designer and new to Claude. The Claude Marketplace has both Canva and Figma plugins. How do they differ?**

They do different jobs. The Canva plugin in the Claude Marketplace works on Canva designs: it searches, creates, autofills and exports them. The Figma plugin generates diagrams and better code from Figma context. A designer who wants to autofill or export a Canva design would use the first, and one who wants code informed by Figma context would use the second. Both are plugins, which connect apps, data and tools to Claude, and both appear on the marketplace's "Most popular" list.